Changes to a cart, to an order's lifecycle or to contacts in a quinbook ticketing system take effect at once when Claude calls the corresponding tool, because these write tools execute immediately. Confirmation with the user beforehand is a requirement set by the bundled skills. Both the write tools and those skills are part of Quinbook, a plugin in the Claude marketplace.